Grant officers at a science foundation want to see the planned stages of a bulk proposal-summarizing job before any stage begins. The developer had considered asking the agent to write out its plan in a chat message and parsing the text.

Claude Managed Agents (beta) supplies the plan as structured data. When an agent starts a dynamic workflow run, a multi-thread job for work with many pieces, the `workflow_run.created` event includes `phases`: the phases that the workflow declares, each with an `id`, a `name` and a `description`. The developer renders `name` as the step label and `description` as its explanation, and stores `id` for matching later phase events.

The list can be empty. Today it holds all of a run's phases, but the API doesn't promise that, so the screen should tolerate a started phase missing from the list and listed phases that never start.